**Q: I assume Scholar Sidekick only looks up DOIs. Half of my reading list is books and arXiv preprints, so is it useless for those?**

That assumption is mistaken. Scholar Sidekick, an MCP plugin in the Claude marketplace, resolves eight kinds of scholarly identifier: DOI, PMID, PMCID, ISBN, arXiv, ISSN, NASA ADS bibcodes and WHO IRIS URLs. A book with an ISBN and a preprint with an arXiv identifier both fall within that list.

Resolving means turning the identifier into structured bibliographic metadata, which is the job of the `resolveIdentifier` tool. That tool takes either one identifier or a batch separated by commas or newlines, so a reading list can be submitted as several identifiers together.